The `browser_toolset_20260801` entry, which enables Claude's browser use tool in the `tools` array of a Messages API request, declares no display dimensions. On supported models such as `claude-opus-5-5`, Claude infers how large the viewport is from the screenshots that your application returns. Keep those screenshots at one consistent size for that reason. The tool entry states no width or height:

```json
{ "type": "browser_toolset_20260801" }
```